A recurring calendar reminder tells the developers of a music-festival lineup planner to sign in again before lunch. Their tokens for the team's self-hosted Claude Managed Agents server expire, and each expiry means another run of `./cma-server-admin login https://cma.example.com`.

That is the behavior when `offline_access` is absent: the token expires and the developer repeats the login. The `ant` CLI can renew the token instead. The administrator adds `offline_access` to `login_scopes` in the issuer entry, which is the identity provider's block under `auth.issuers` in the settings file:

```yaml
login_scopes: [openid, cma-server.access, offline_access]
```

The other scopes stay in the list. They are the ones that the provider needs to issue a token whose `aud` claim appears in the entry's `audiences`. The change is on the administrator's side, since the field lives in the server's settings.